In a session override for Claude Managed Agents (beta), `effort` sets the effort level at which the session's model runs. Its place is inside the `model` object of `agent_with_overrides`, the form of the `agent` parameter that changes configuration for one session. The level has to be one that the chosen model supports, and anything else returns a 400 error. A `model` override with no `effort` falls back to that model's default level.